After a busy week of merging new plugin submissions and dropping a few old listings, a release manager finds extra notes in the ownership report about publishers who are either unrecorded or no longer listed. She asks whether something broke.

Nothing did. These are the two info-level findings of the `owner-liveness-sweep` action in anthropics/claude-plugins-community, which keeps a baseline of owner logins and their GitHub account ids. `unbaselined` marks a live owner not yet in that baseline, which is normal after new entries merge. `baseline_orphans` marks baseline owners whose entries have left the corpus. One operation settles both: running the sweep in `refresh` mode folds the unbaselined owners in and prunes the orphans. Neither finding fails the run.